**`claude plugin validate` and unsafe paths**

`claude plugin validate` is the Claude Code command for checking a plugin, and Claude Code 2.1.325 (November 13, 2026) changed it to report some unsafe paths and links found in a plugin's folder. In that same release, plugin loading was changed to skip those paths and links.

```
claude plugin validate
```